A developer whose team uses the recommended authentication path for Claude in Amazon Bedrock does not assume the role personally. Bedrock assumes the Bedrock service role for the developer at the time of the API call. For that to be allowed, the developer must be permitted to pass the role. The AWS administrator who provisioned the service role grants this permission on the service role ARN, and its name is `iam:PassRole`.